Month-end is near, and a senior accountant who just had new crypto mappings applied wants evidence that the journal now looks right.

Step 7.5 of the `tres-erp-rule-suggestions` skill in the TRES Finance plugin for Claude Code covers this and is optional but recommended. After the ERP rules are applied, Claude suggests re-exporting a presync report, which shows how the current rules map transactions to accounts: "Rules are applied. Want me to export a fresh presync report to validate the journal looks correct?"

If the accountant agrees, Claude exports and analyzes the report, checking four things:

- `no_account_matched` equals 0, which means full coverage.
- Clearing accounts have a near-zero net.
- No unexpected accounts appear.
- The volume handled by the default rule, the catch-all fallback, is reasonable and consists only of edge-case transactions.